**Q: What could make a migration from Claude Opus 4.6 to Claude Opus 5.6 start billing at premium prices without us opting in to anything?**

Look for `speed: "fast"` in your requests. That setting asks for fast mode, but Claude Opus 4.6 can accept it and still run at standard speed, so it may have stayed in your code unnoticed.

Claude Opus 5.6 treats it differently. Where the model has fast mode, such as Claude Models on Google Cloud (Anthropic managed or Google managed), those requests are billed at premium prices. Where fast mode isn't available for the request, you get an error.

To stay at standard speed, delete `speed` from Messages API requests, along with the `fast-mode-2026-02-01` beta header if you send it.